**LiteLLM route `bedrock/us.anthropic.claude-opus-4-7` for Claude's Office add-ins**

The model string `bedrock/us.anthropic.claude-opus-4-7` tells a LiteLLM gateway to send requests from the Claude for Microsoft 365 add-ins on to Amazon Bedrock. In the example `config.yaml`, it sits under `litellm_params` beside `aws_region_name: us-east-1`, and the entry is named `claude-opus-4-7`.

```yaml
model_list:
  - model_name: claude-opus-4-7
    litellm_params:
      model: bedrock/us.anthropic.claude-opus-4-7
      aws_region_name: us-east-1

litellm_settings:
  drop_params: true

general_settings:
  master_key: os.environ/LITELLM_MASTER_KEY
```

LiteLLM is a third-party proxy service. Anthropic does not endorse, maintain or audit its security or functionality, so the example is informational and may become outdated.